**Q: I've got one service account in our Claude API organization that I need to inspect, maybe change, and eventually retire. What are the calls for working with a single one?**

The Claude API beta reference gives three, all keyed on the service account's ID. Get Service Account retrieves it with `GET`. Update Service Account uses `POST` on that same path. For retiring it, Archive Service Account is a `POST` to the path with `/archive` added.

```
GET  /v1/organizations/service_accounts/{service_account_id}
POST /v1/organizations/service_accounts/{service_account_id}
POST /v1/organizations/service_accounts/{service_account_id}/archive
```

An Admin API key is not accepted for any of the three. Each call needs an OAuth access token with the `org:admin` scope, from `ant auth login --scope org:admin` or a workload identity federation rule.